A recruiting platform's engineer has run the Helm stop commands for a compromised, already archived Claude Enterprise MCP tunnel. The commands delete the deployment, replica sets and gateway pods, then uninstall the release. The last one still prints some rows:

```bash
kubectl -n mcp-tunnel get pods
```

He can't tell whether the shutdown is finished.

The rule is that a listed tunnel pod means running the stop commands again. Only two kinds of pod are allowed to remain:

* `mcp-tunnel-setup` pods left by a failed setup Job, which can stay until the stored credentials are deleted
* On Argo CD installs, finished pods from the `mcp-tunnel-cert-renew` CronJob

His listing includes a gateway pod, which fits neither exception, so he repeats the sequence and looks at the listing again. Afterward he copies any saved log files that haven't yet reached a safe system.